# What Claude Code costs a team

Claude Code, Anthropic's coding tool, charges by API token consumption. No fixed per-developer price follows from that, because the number of tokens a person consumes depends on how they work. Three things move the figure widely: the model selected, the size of the codebase, and usage patterns such as running multiple instances or running automation. Prices for the subscription plans (Pro, Max, Ultra, Team and Enterprise) are published separately at claude.com/pricing.

Enterprise deployments give a sense of scale:

| Measure | Figure across enterprise deployments |
|---|---|
| Average per developer per active day | around $13 |
| Average per developer per month | $150-250 |
| Daily cost that 90% of users stay below | $30 per active day |

These numbers describe enterprise deployments in aggregate, and a particular team can differ from them for the reasons above. The recommended way to estimate your own spend is to begin with a small pilot group, measure its consumption with the cost-tracking tools built into Claude Code, such as the `/usage` command, and treat the result as a baseline before rolling the tool out more widely.

Once a baseline exists, the work divides into two kinds. Managing cost means tracking token usage and setting team spend limits. Reducing cost means changing how many tokens are spent and at what rate, and Claude Code offers four levers for that: context management, model selection, extended thinking settings, and preprocessing hooks.